Zoom Phone Smart Embed CRM Integration is listed as a common use case by `zoom-general`, the cross-product reference skill of the partner-built Zoom plugin in Anthropic's knowledge-work-plugins repository. It builds CRM dialer and call logging flows using Smart Embed plus Phone APIs. The plugin skills it needs are `phone`, `zoom-oauth` and `zoom-webhooks`, all three together.